**Q: Can I narrow project usage to a couple of projects and one team? How do multiple filters combine?**

Use `filter[]` on Get Project Usage, the beta Claude API endpoint `GET /v1/organizations/analytics/projects` (Claude Enterprise plan, `read:analytics` scope). Each entry has the form `dimension:value`, and the supported dimensions are `project_id`, `rbac_group_id` and `user_id`. Repeating the parameter means OR within one dimension and AND across dimensions. The request below therefore matches either project, and only for that group. You can send at most 100 entries, and an unsupported dimension returns 400. Replace the braced placeholders with real IDs.

```bash
curl -G https://api.anthropic.com/v1/organizations/analytics/projects \
    --data-urlencode 'filter[]=project_id:{first_project_id}' \
    --data-urlencode 'filter[]=project_id:{second_project_id}' \
    --data-urlencode 'filter[]=rbac_group_id:{id}' \
    -H 'anthropic-version: 2026-10-21' \
    -H "Authorization: Bearer $ANTHROPIC_API_KEY"
```